A publisher is preparing two Claude Platform workspaces. The manuscript-feedback tool will keep data in the publisher's own bucket, while the newsletter drafter leaves storage to Anthropic. Both should be encrypted with the publisher's own key, and the admin wonders whether the setup is identical.

It differs by one step. A customer-managed key (CMEK) is a key from your key management service that you attach to a workspace. If the workspace will use customer-owned storage, as the manuscript tool will, you first connect a storage destination to the organization under **Storage destinations**, and attach the key after that.

The newsletter drafter uses Anthropic-managed storage. For that workspace the admin selects the key under **Encryption key** on the Claude Console's Data retention page and saves, and nothing further is required.